**Where `system` and `tools` go in a message thread**

`system` and `tools` are create-only fields in a message thread, the Claude Messages API beta that stores a conversation briefly on the server. They accompany this value:

```json
"thread": {"type": "create"}
```

They must be absent from any request whose `thread` type is `continue`. Sending either one there returns a 400, and a `null` value counts as sending it. A replay, which rebuilds a thread the API couldn't continue, is a create request, so it includes both fields again.